Where an organization webhook endpoint delivers, when it was made and when it last changed are all recorded per endpoint in the Claude API (beta). The HTTPS delivery address is `url`, while `created_at` and `updated_at` hold the two times in RFC 3339 format. A short label lives in `name` and notes live in `description`, each an empty string if nothing was supplied. Together with `id`, `state`, `disabled_reason` and `enabled_events`, these fields make up the `BetaOrganizationWebhookEndpoint` object, which `GET /v1/organizations/webhooks` lists when called with `anthropic-beta: webhooks-2026-10-07`.